A customer who has gone quiet has not been turned down, and the claude-for-manufacturing plugin forbids its `quote-build` skill from treating such an inquiry as declined. The skill may hold off quoting, or it may produce a quote whose exclusions name the questions that were never answered. This rule in the plugin's intake form contract applies when the form's `inquiry_state` field has the value `stale`.